**A flowchart that shows up as code**

Hassan, a business analyst, asks Claude in VS Code for a flowchart of his team's order approval process. The reply contains a block of code, and he has been pasting such blocks into another tool to see the picture.

The code is Mermaid, a text format for diagrams. Claude can write flowcharts and other diagrams in it, and the Claude Code VS Code extension can display them as drawings in the response. Two conditions must both hold:

- The **New Look** setting is turned on.
- The extension is version 2.1.334 or later.

Hassan confirms that his extension version is recent enough and turns on **New Look**. With both in place, he sees Mermaid diagrams in the chat panel as drawings instead of code.